Sunita has no company card, and her manager at a moving company won't approve one for an experiment. She wants to try prompts in a browser, then build an assistant that turns customers' room-by-room lists into packing estimates, and perhaps grow it into an agent.

The company's Claude Team plan can fund every stage. Claude Max, Ultra, and Team plans include monthly API credits, and using them doesn't require adding a payment method to Claude Platform. They cover the playground in the Claude Console, the Claude API, Claude Managed Agents, and the Claude Agent SDK.

The plan's Primary Owner or an Owner, who also needs the Admin or Billing role in the Claude Console organization, links that organization to the plan. Sunita then works inside it. Claude Code, extra usage in the Claude apps, and cloud platforms fall outside the credits.